**Pinning a Python server's packages for the Claude plugin directory**

A PyPI version number alone doesn't count as a pin, because a project's owner can add files to a release after publishing it. An organization with Verified status therefore pins a plugin's Python MCP server with a `uv.lock` lockfile and launches it through `uv run`. The option order is fixed, and only `my-server` and `server.py` are yours to rename in `.mcp.json`. Claude Code fills in `${CLAUDE_PLUGIN_ROOT}` with the folder where the plugin is installed.

```json
{
  "mcpServers": {
    "my-server": {
      "command": "uv",
      "args": [
        "run",
        "--directory", "${CLAUDE_PLUGIN_ROOT}",
        "--project", "${CLAUDE_PLUGIN_ROOT}",
        "--frozen", "--isolated", "--no-dev", "--no-build", "--no-config", "--no-python-downloads",
        "${CLAUDE_PLUGIN_ROOT}/server.py"
      ]
    }
  }
}
```